**One of our agents is moving from `claude-sonnet-4-6` to `claude-opus-5-6`. Will the prebuilt self-hosted workers have a different release status afterward?**

The status stays the same. Prebuilt self-hosted workers for Claude Managed Agents are in beta on every model, so they are in beta with `claude-sonnet-4-6` and still in beta with `claude-opus-5-6`. Support isn't an obstacle either: the Managed Agents API lists support for all models, on both the Claude API and Claude Platform on AWS. Since the beta label belongs to the feature and not to your model choice, keep the `managed-agents-2026-04-01` beta header in place after the switch. Your workers, which claim sessions and run their tool calls, need it with either model.